**Continuing a turn that was using tools**

An agent's response pauses with an `available` resumption token, and it happens to contain a finished tool call plus a container from an earlier step. The follow-up request should echo the call exactly as a complete block and attach no result to it. It should also pass along the container's ID next to the token. In field terms: send `tool_use` without `tool_result`, and send the ID of any returned `container`. These are the tool rules for resuming in the Claude API's Resumable Messages beta.